"Stop an agent's access" is a procedure that may need a second run in self-hosted Claude Managed Agents. It removes the MCP server's entries and toolsets from the agent and its subagents, has the authorization server refuse them and revoke their tokens, restarts your servers, and revokes other vault credentials for that MCP server where they were issued. After a restore in a rollback to a release with workload authorization grants (beta), run it again for any agent you had stopped, and repeat each deletion made after the backup.